To go on restricting who reaches port 8400, the API port of a self-hosted Claude Managed Agents server on Kubernetes, after enabling the egress gateway proxy, your network policies must admit three groups. These are clients or the load balancer, the dispatcher and sandboxes in namespace `cma`, and pods in namespace `cma-server` with the label `anthropic.com/role: environment`. A Prometheus scraper on metrics port 9464 also goes in your policies, with `server.telemetry.prometheus.scraper.namespace` left unset. The switch for this arrangement is `egressGateway.ownAPIPortPolicy: true` in `cma-server-values.yaml`.